After Inference hooks inspection is suspended, an administrator may ask whether requests were rejected or let through. A value of `"fail_closed"` means rejected and `"fail_open"` means they proceeded uninspected, and that value is in `fail_mode`. The cause, repeated failed calls to the organization's Inference hooks endpoint, appears as `"webhook_error"`, currently the only `trigger_reason`. A value like `"claude-code"` or `"claude-ai"` in the optional `surface` field tells which product's failing request tripped the breaker. All three belong to the `inference_hooks_circuit_breaker_tripped` activity in the Claude Compliance API feed, `GET /v1/compliance/activities`.